**Quick check: connector URLs and token names for a Claude Enterprise MCP tunnel. Our customer-managed key or Anthropic's?**

Anthropic's. Even when your organization uses customer-managed encryption keys, Anthropic's key encrypts three kinds of MCP tunnel data:

- The names of your tokens
- Certificate fingerprints
- Connector URLs

Note the split on certificates. A certificate authority (CA) certificate that you add while your key is active is encrypted with your key, as is a tunnel name added in that period, but certificate fingerprints stay under Anthropic's key.

The MCP requests and responses themselves belong to neither list. They follow the key coverage of whichever Claude product sends them, so check that product's coverage to learn which key applies to the traffic.